**Logging which subagent is starting, with the Python Agent SDK**

A hook callback can record each subagent as it starts by handling the `SubagentStart` event in the Claude Agent SDK for Python. The event-specific data is small: the subagent's unique identifier in `agent_id`, its type in `agent_type`, and the event name in `hook_event_name`. No other keys are added beyond the common `BaseHookInput` fields like `session_id` and `transcript_path`. This input shape is called `SubagentStartHookInput`.

```python
async def on_subagent_start(input_data, tool_use_id, context):
    print(input_data["session_id"], input_data["agent_id"], input_data["agent_type"])
    return {}
```